A data analyst named Wen shares a Python notebook that reports on her organization's Claude usage. Teammates keep running it with no credential set, or with the wrong kind, and the failure only shows up later, when a request is sent.

The Claude Cookbook's Python wrapper for the Usage & Cost Admin API checks the Admin API key as soon as the client is created. When no key is passed in, it reads `ANTHROPIC_ADMIN_API_KEY` from the environment. It raises a `ValueError` if the key is missing or does not start with `sk-ant-admin`:

```python
import os

class AnthropicAdminAPI:
    def __init__(self, api_key: str | None = None):
        self.api_key = api_key or os.getenv("ANTHROPIC_ADMIN_API_KEY")
        if not self.api_key:
            raise ValueError(
                "Admin API key required. Set ANTHROPIC_ADMIN_API_KEY environment variable."
            )
        if not self.api_key.startswith("sk-ant-admin"):
            raise ValueError("Invalid Admin API key format.")
```

With this constructor, Wen's teammates see the cause in the first cell.